**Senior partner-level feedback from Claude**

Senior partner-level feedback is the review Claude offers in Claude Academy's case interview practice example once the learner has written a recommendation. The draft can be rough. Claude says it will comment on both the analytical approach and the strategic reasoning, and it lists five things it will look for: analytical rigor, logical structure, data usage, strategic insight, and practical implementability.